**Design note: a minimal-budget Claude migration and the limits of its numbers**

*Context.* An app is moving from an older Claude model to a current one, with cost reduction as the goal. The eval budget covers only one or two cells, where a cell is one model at one effort level. The round-0 diagnostic, run before any search, reads "exception class".

*Decision.* Test the same-tier successor model at low effort directly. Under those two conditions, the tiny budget and that diagnostic reading, this shortcut is defensible.

*Accepted risk.* A cost inversion could go unseen. A higher tier at low effort can cost less than a lower tier at more effort, and this plan never looks for that.

*How to interpret the cost reading.* Treat it as cache-cold. The prompt cache is per-model, and on the Messages API the top-level effort shapes the rendered prompt, so the new cell cannot be assumed to benefit from anything another cell cached. Production should be cheaper than the measured figure by the cache rate. The cell will either be warmed before measurement or have its reading annotated as cold.

*How to interpret the score.* One eval pass shows whether the successor cleared the quality floor. It does not establish that the successor ranks above or below the old model when the gap is small, because sampling alone can shift a pass by several points.

*Omitted on purpose.* A quality-reference run of the top tier at high effort would reveal the quality ceiling, but it is skippable on tight budgets and is left out here.